# Worked example: shipping a command in a Claude Code plugin's `bin/` folder

Suppose a plugin named `my-plugin` should give Claude a small command-line helper. Claude Code supports this through a `bin/` directory at the plugin root. While the plugin is enabled, every file in that directory is on the `PATH` of the shell that the Bash tool uses, which means Claude can call the file by its bare name.

**Write the script.** Save this as `bin/hello-plugin`:

```bash
#!/bin/bash
echo "hello from my-plugin"
```

**Mark it executable.**

```bash
chmod +x bin/hello-plugin
```

**Load the plugin and try it.** Ask Claude to run `hello-plugin`. The Bash tool result contains the script's output, `hello from my-plugin`.

**Check the PowerShell case.** If Claude runs a command with the PowerShell tool outside the sandbox, that command also has the `bin/` files on its `PATH`. A PowerShell command inside the sandbox does not find them.

**Pick a distinct name.** The user's own `PATH` entries are searched ahead of plugin `bin/` directories. Naming the script `git` or `ls` would therefore not replace the system command, because a plugin cannot shadow those.

**Consider the audience.** Adding a top-level `bin/` directory has a cost: claude.ai and Cowork will not install such a plugin. That holds even when the plugin is distributed through claude.ai organization settings.